**Q: I got an EIO error in Claude Code while it was saving a file. Can I assume the change was written anyway and move on?**

Don't assume that. The message `EIO: the drive did not confirm that it stored the new content` means that Claude Code received no confirmation from the drive that the new content was stored.

Check two things about the drive that holds the file: that it has free space, and that it is working. Once both are fine, make the change again. The recovery is the same whether you run Claude Code in the CLI, in the Desktop app or in a cloud session, since all three wrap the same CLI.